**How to confirm a DataHub Cloud connection with `datahub-setup`**

The DataHub Cloud plugin, available from the Claude marketplace on claude.com, includes a component called `datahub-setup`. Its marketplace description says that it verifies and troubleshoots the DataHub Cloud connection and that it is for use when a user wants to set up DataHub. The component confirms three conditions, which can be read as three questions in the order the description gives them.

1. **Is the server reachable?** The plugin does its work via the DataHub Cloud MCP server, the server that connects Claude to DataHub Cloud. `datahub-setup` confirms that this server can be reached.
2. **Is authentication working?** The component checks that authentication on the connection is functioning.
3. **Can Claude access the catalog?** The component confirms that the DataHub catalog is open to Claude.

As an example, consider an analyst who adds the plugin through the listing's "Add to Claude" link and wants to set up DataHub before asking Claude for a query. That request is a case `datahub-setup` is meant for, and the analyst would use it to confirm all three conditions or to troubleshoot one that is not met.

The analyst can then turn to the four tasks that the plugin's listing names. These are writing SQL grounded in real metadata, searching the catalog, checking data quality, and tracing lineage, which means following where data comes from and where it goes. The listing describes these tasks as running via the same DataHub Cloud MCP server whose reachability `datahub-setup` confirms.